**Briefing: inconsistencies in Zoom's Meeting SDK Android docs**

Anyone reading Zoom's documentation for the Meeting SDK on Android may run into two irregularities. Both are recorded in the Android versioning and compatibility reference of the Zoom plugin's Meeting SDK skill, which lives under `partner-built/zoom-plugin` in the anthropics/knowledge-work-plugins repository. The reference lists them as contradiction and drift notes.

*Scope of the observations.* The notes sit alongside a specific baseline. The docs examined were the Meeting SDK Android docs tree that was current when it was crawled, and the local SDK package observed was version `v6.7.5.37500`.

*Old and new paths coexist.* The docs hold legacy and current path variants together. The reference contrasts `add-features` sections with `custom-ui/default-ui` sections, so a reader browsing the tree can encounter either kind of path.

*Odd suffixes in page titles.* Certain page titles carry suffix artifacts, meaning leftover text at the end of the title, with `| MSDK | And` given as an example. The reference attributes these to inconsistencies in how the documentation was generated. They do not point to functional differences in the API, so a suffix of this kind is no evidence that the API described on that page works differently.

*Connection to upgrade work.* The split between custom UI and default UI also appears in the reference's compatibility advice. It holds that custom UI flows are more likely to break than the default UI after an SDK update, and for that reason it calls for validating custom UI flows following every update.